Priya runs support tooling for an online furniture store. Her agents see a list of orders inside the chat, and when one clicks an order she wants that click to show up in the conversation and get a reply, as if the agent had typed it.

In an MCP app widget built on `@modelcontextprotocol/ext-apps`, `app.sendMessage({ role, content })` does this. The messaging reference in Anthropic's `build-mcp-app` skill says the call injects a visible message into the conversation, and that the message appears in chat and Claude responds to it. This is how user actions become conversation turns.

```js
app.sendMessage({
  role: "user",
  content: [{ type: "text", text: "User selected order #1234" }],
});
```

The role is `"user"` because the widget speaks on the user's behalf. The content is an array holding an object with `type: "text"` and the text itself.